**Worked Example: Taking a Server Card Change Through Approval**

Suppose a contributor has three ideas for MCP Server Cards, the standardized discovery documents defined by the Server Card Working Group of the Model Context Protocol (MCP). She raises them in the #server-card-wg Discord channel and brings them to the Working Session, the weekly 60-minute meeting held for technical discussion and proposal review. Each idea needs a different approval.

**Idea A is an additive spec change.** The sequence has two stages. The working group first reaches consensus, and the Core Maintainers then give their approval. Consensus in the group is not enough to change the specification.

**Idea B is a breaking change.** Breaking or fundamental spec changes start with working group consensus as well, and then need Core Maintainer approval plus wider review. That wider review is what separates this path from the additive one.

**Idea C asks the group to take on a topic beyond its charter.** This is a scope expansion, and Core Maintainer approval is required for it.

Core Maintainers therefore appear in all three paths.

Assume that Idea A is accepted. Measured against the working group's success criteria, the acceptance speaks to only one of four items, namely spec changes accepted by Core Maintainers. The group also counts as success that SDK implementations are available, that real-world clients with reach implement the proposal, and that real-world servers with reach do so too. An accepted change with no SDK support and no adopters would leave three of the four criteria unmet.